**Is it fine to keep Python utilities alongside the Markdown in one Agent Skill, or do they need to live elsewhere?**

Keep them together. A Skill directory can combine instructions, reference files and scripts, as Anthropic's PDF example does:

```text
pdf/
  SKILL.md
  FORMS.md
  reference.md
  examples.md
  scripts/
    analyze_form.py
    fill_form.py
    validate.py
```

`SKILL.md` carries the main instructions and loads when the Skill is triggered. Three files load as needed: `FORMS.md` (form-filling guide), `reference.md` (API reference) and `examples.md` (usage examples). Under `scripts/`, `analyze_form.py` is a utility script that is run, not loaded. Next to it, `fill_form.py` handles form filling and `validate.py` handles validation.